A developer maintaining an inventory tool for bike shops tests Claude API calls from a shell script. Her routine has three steps: print a token, copy it to the clipboard and edit the script. She would like the script to fetch the token itself.

Shell command substitution, the `$(...)` syntax that replaces a command with its output, handles this inline. After signing in to the `ant` command-line tool with `ant auth login`, she writes this header in her `curl` command:

```bash
-H "Authorization: Bearer $(ant auth print-credentials --access-token)"
```

The shell runs `ant auth print-credentials --access-token`, which prints the active profile's access token, and inserts the result after `Bearer`. The command also refreshes a token that is expired or near expiry. If the script moves to CI, it should authenticate with Workload Identity Federation.